An HR administrator, Sam, learns that hiring now includes an extra approval before offers go out. Only one part of the recruiting flowchart is affected, and Sam does not want to rebuild the whole diagram and risk a result that looks unlike the department's other charts.

Sam's team already keeps a dedicated Claude Project for process mapping, with its process documents and flowchart standards uploaded to Project Knowledge. When a procedure changes, the method is to start a new conversation in that Project and describe the updates. Sam writes that a new approval step now comes before the offer stage and asks for the chart to reflect it. Because Claude maintains context on the existing diagrams and the team's conventions within the Project, it updates the specific section while preserving consistency, with no need to start the flowchart from scratch.